`client.beta()` is the namespace through which the Anthropic Rust SDK reaches Claude Managed Agents, and its methods add their beta header themselves. Under it, `sessions().create(params)` is an async call that creates a session from a `SessionCreateParams` naming an agent and an environment that already exist.

```rust
use anthropic::types::beta::sessions::SessionCreateParams;

let params = SessionCreateParams::builder()
    .agent(&agent_id)
    .environment_id(&environment_id)
    .build();
let session = client.beta().sessions().create(params).await?;
```

Among the clients for cloud platforms, only `platforms::aws` and `platforms::google_cloud` have these methods.